A town library's technician wrote a script that copies the current signing files to safe storage each time he retries a swap. The catalog tools run on Docker Compose with a signing authority that he supplied.

For a Claude Enterprise MCP tunnel, that backup must happen only once. The deploy command overwrites the old certificate authority (CA) files in `data/own-ca/` before setup runs, so after the first run those files are no longer the old ones. Before that first run, store the output of `sudo cat data/own-ca/ca.crt` in your secrets manager with the old `ca.key`. Going back needs both, so keep them until the old CA is revoked.

Then run this from the deployment directory, on the first host if you added hosts, with `/path/to` replaced by the new CA's directory:

```bash
sudo install -m 0400 -o 65532 -g 65532 /path/to/ca.crt /path/to/ca.key data/own-ca/ &&
  docker compose run --rm -T setup
```